Comparing Amazon, Google Cloud, Microsoft and Anthropic's own Claude API on one question, whether Claude can keep a progress log that the next session reads, turns up no difference. All seven platforms involved give the same answer: Available, on the Messages API, for all models. A single support entry for the memory tool, the client-side tool that provides such persistent files, covers them together.